**`agent.custom_tool_use` with `evaluated_permission` `allow`**

This Claude Managed Agents (beta) event asks the client to run a custom tool. A loop following dynamic workflow runs answers it on arrival. If the server refuses the answer with a 400, log the refusal and go on. In Python, inside the event loop (`call_tool` is your own function and returns text):

```python
if event.type == "agent.custom_tool_use" and event.evaluated_permission == "allow":
    result = call_tool(event.name, event.input)
    try:
        client.beta.sessions.events.send(
            session.id,
            events=[{
                "type": "user.custom_tool_result",
                "custom_tool_use_id": event.id,
                "content": [{"type": "text", "text": result}],
            }],
        )
    except anthropic.BadRequestError as error:
        print(f"Answer to {event.name} refused: {error.message}")
```